An app built on the Zoom Meeting SDK can pan, tilt and zoom another participant's camera, provided that participant has granted permission. Cameras that allow these movements are called PTZ (Pan-Tilt-Zoom) cameras. The app first picks the target user and asks the `IMeetingVideoController` for a helper specific to that user. If no helper comes back, either there is no such user or their camera cannot be controlled. The object returned on success is the `IMeetingCameraHelper`, as the Zoom plugin's `video-advanced.md` guide shows.

```cpp
IMeetingVideoController* videoCtrl = meetingService->GetMeetingVideoController();
if (!videoCtrl) return;

IMeetingCameraHelper* cameraHelper = videoCtrl->GetMeetingCameraHelper(targetUserId);
if (!cameraHelper) return;
```